A team that wants its Go service's Claude requests to appear as spans in an observability platform can get them from the Anthropic Go SDK itself. The SDK produces one span for every request it sends, provided that the application has registered a tracer provider. The standard behind both the provider and the spans is OpenTelemetry.